**Who is asking, and who the token is for**

When an AKS (Azure Kubernetes Service) pod requests an Entra token for the Claude API, the request answers two questions with two client IDs that must not be swapped. The party asking is the managed identity, whose client ID arrives through the webhook-injected variable `AZURE_CLIENT_ID`. The party the token is addressed to is the audience app registration, whose client ID is `<APP_ID>` and appears in the scope. This Python excerpt shows each in its place:

```python
data={
    "client_id": os.environ["AZURE_CLIENT_ID"],  # caller
    "scope": "api://<APP_ID>/.default",          # audience
    # grant_type and client assertion fields omitted
}
```